**Does setting `tolerations` alone pin the MCP tunnel pods to my tainted nodes?**

No, pinning takes a second value. In the Helm chart for the Claude Enterprise MCP tunnel stack, `tolerations` is what you set to run on tainted Kubernetes nodes. To keep the pods on those nodes, also set `nodeSelector`.

Add both to `values.yaml`, making sure neither key appears twice, because Helm silently keeps only the last block of a repeated key. You can see the chart's full set of values with `helm show values` and the chart address. On a running install, apply the change after editing.